**`anthropic-efs-review-removal`: what's its scope?**

It is the review role's source identity for removal, meaning the label a caller sets when assuming that role to delete. In the Enterprise Frontier Safeguards (EFS) Amazon S3 Terraform file for a customer-held bucket, a session with this identity may call `s3:ListBucketVersions` and `s3:DeleteObjectVersion` for three prefixes: `review-cases/*`, `review-summaries/*` and `review-notices/*`. The `review-responses/*` prefix is absent from that list.

The review role's statements for `s3:PutObject`, `s3:GetObject` and `s3:ListBucket` all shut this identity out with the same condition:

```hcl
StringNotEquals = { "aws:SourceIdentity" = "anthropic-efs-review-removal" }
```

A removal session thus gets none of those write, read or listing grants.